**Where semantic tool search applies**

Semantic tool search, the pattern in the Claude Cookbook recipe "Tool search with embeddings", gives Claude one `tool_search` tool that returns relevant tools on demand. It can be applied to domain-specific tool libraries, including internal APIs, database operations, internal systems and third-party integrations. The recipe notes that the pattern is used in production by teams that manage large tool ecosystems where context efficiency is critical. Its own Python demonstration uses weather and finance tools.